**Q: Do I have to map every Claude model name to its Bedrock ID by hand in the Claude apps gateway?**

Usually not. With this line in `gateway.yaml`, the Claude apps gateway translates the model names that Claude Code sends for each upstream provider, using a built-in catalog:

```yaml
auto_include_builtin_models: true
```

For example, the catalog maps `claude-opus-4-8` to `us.anthropic.claude-opus-4-8`.

To expose only specific models, set the option to false and add a `models:` list.

Three cases call for a `models` block rather than the minimal configuration alone:

- provisioned-throughput ARNs
- non-US regions
- Opus 5.6 and Sonnet 5.6